A product manager remembers that her team built a checkout dashboard in Grafana, but she recalls only a word from its title and a label someone attached to it.

Grafana's `GET /api/search` handles this lookup, as described in the grafana-api skill reference in Anthropic's claude-tag-plugins repository. It accepts `query`, `type` (`dash-db` or `dash-folder`), `tag`, `folderUIDs`, `starred`, `dashboardUIDs`, `limit`, `page` and `sort`. Both `tag` and `folderUIDs` are repeatable, `limit` is at most 5000, and `sort` takes `alpha-asc` or `alpha-desc`.

```
GET /api/search?query=checkout&type=dash-db&tag=payments&tag=prod&sort=alpha-asc
```

Here the repeated `tag` parameter passes two tags in one request, and the results are sorted alphabetically. If she wants to see which orderings the instance offers, `GET /api/search/sorting` lists the available sort options.